**Sequence: how Cox Communications got from a request to working agents**

These stages follow the account in the Claude customer case study on Cox Communications and Accenture, dated June 29, 2026.

**Stage 1: a five-year request.** Cox's leadership kept asking Eric Pace, head of the company's AI Center of Excellence, for "actual marketing automation." Automated steps in the flow would not satisfy the request, and neither would more SaaS applications that ease the work humans already do. Until recently, the case study says, the building blocks for it did not exist.

**Stage 2: the operating model.** Before any product was built, Cox and Accenture settled how execution would run between the traditional IT teams and the new AI Center of Excellence. Katherine Mohrig, who leads the Cox engagement at Accenture, said, "We had to make the operating model concrete, down to almost a task level, across the AI product development life cycle." She contrasted that with a "high level, directional hub-and-spoke" model.

**Stage 3: spreading skills.** Accenture chose to expand the foundation that Cox already had and did not impose a top-down program. It seeded champions across Cox's different technology stacks and trained teams to train others.

**Stage 4: the default model.** Cox runs primarily on Amazon Web Services (AWS), which made Claude the natural default, and side-by-side comparisons on Cox's own use cases confirmed the choice. Pace cited outputs more aligned to Cox's business problems and to its responsible AI principles. For the 128-year-old family business, that responsible-AI focus mattered as much as performance.

**Stage 5: the products.** With the model and its controls settled, work turned to products. Accenture built the marketing and sales agents and the harnesses with context and data systems, while Cox steered the work to its highest-value priorities.